Tomasz has loaded his company's yearly report into a searchable store of numbers. An executive types a question in ordinary words, and Tomasz isn't sure what to hand to the search.

The question has to become an embedding, a numeric representation of text, just as the report's chunks did. This is step 4 of the retrieval-augmented generation (RAG) implementation in the Claude Academy course "Building with the Claude API", shown in Python:

```python
user_embedding = generate_embedding("What did the software engineering dept do last year?")
```

`generate_embedding` is the same course helper that embedded the chunks in step 2. It accepts either a list of strings or a single string, so one function covers both jobs. Tomasz then passes `user_embedding` to the vector store's search in step 5, which finds the most relevant chunks.